**My old startup script runs `claude remote-control --sandbox`, and since updating it just errors out. Did sandboxing for remote sessions go away?**

The flag went away, but sandboxing didn't. Both `--sandbox` and `--no-sandbox` were removed from the Remote Control server command in Claude Code v2.1.300. Passing either one makes the server exit with an error instead of starting, so delete it from your script:

```bash
claude remote-control
```

To sandbox the sessions that the server starts, turn on sandboxing in a settings file. If you want to hand a particular JSON settings file to the server's sessions, `claude remote-control --settings <file>` does that on Claude Code v2.1.321 or later.